**`init failed`: read the cause, then find the status**

`init failed` is what the setup component of a Claude Enterprise MCP tunnel logs on failure, followed by the cause. On Helm, read it with:

```bash
kubectl -n mcp-tunnel logs job/mcp-tunnel-setup
```

An install with another name uses that name in place of `mcp-tunnel`. When a status such as 401 comes after `registering certificate`, that status determines the fix. Correct the cause and run setup again, unless the fix for that particular error gives another step.